**Questions and answers: keeping a Claude Code deployment secure over time**

The answers draw on Anthropic's guide "Scaling agentic coding across your organization."

*What happens when a developer's settings differ from the administrator's?*
Enterprise managed policy settings take precedence over user and project settings. Admins use them to distribute configurations and permitted MCP tools to all Claude Code users. MCP stands for Model Context Protocol, the standard that links AI models to external data sources and tools. Anthropic says this centralization makes a powerful but potentially inconsistent individual tool into a governed, enterprise-ready development platform.

*Is an MCP server's approval permanent?*
The guide recommends scheduling quarterly reviews of every approved MCP server. Reviewers look for security updates, vulnerability reports and shifts in vendor security practices. Teams should also maintain an integration lifecycle with deprecation plans for tools that fall short of evolving security standards.

*Can Claude Code audit GitHub Actions workflows?*
Yes. A team can configure a `/security-review` slash command that audits those workflows for security vulnerabilities, using the policies defined in its CLAUDE.md files as the standard to check against.

*How can accumulated weaknesses be managed?*
The guide suggests security debt tracking. Claude Code identifies and catalogs technical security debt, such as outdated dependencies, deprecated security practices or missing security controls, and is used to prioritize remediation efforts.

*Do developers learn anything from these reviews?*
That is the aim of what the guide calls collaborative security education. Letting Claude Code explain security issues in developer-friendly terms makes each review a learning opportunity rather than just a compliance checkpoint.